"Nothing is made up to fill gaps: no invented reviews, prices, phone numbers or opening hours." WeInc makes this statement about the business websites that its Claude plugin produces. By WeInc's account, a page's content is limited to the information the user gave Claude, so a price or phone number that was never mentioned does not appear. The plugin is Instant Website by WeInc, listed in the Claude marketplace.